**How long and how often Claude Code retried a failed request**

When an API request in Claude Code fails after several tries, telemetry can show how many tries there were (`total_attempts`) and how much wall-clock time they took together (`total_retry_duration_ms`). The last error message is in `error`, and the model involved is in `model`. A numeric HTTP code appears as `status_code`, though a non-HTTP error leaves that attribute out. `speed` reads either `"normal"` or `"fast"`. All six values arrive on one OpenTelemetry event, `claude_code.api_retries_exhausted`.